**Hooks in the Claude Agent SDK**

Hooks are callbacks that the Claude Agent SDK fires at specific points in the agent loop. The agent loop is the cycle in which Claude evaluates a prompt, calls tools, receives their results and repeats until the task is complete. A hook attaches your own code to one moment of that cycle, for example before a tool runs, after the tool returns, or when the agent finishes. Each moment is a named event, such as `PreToolUse`, `PostToolUse` or `Stop`, and both the Python and TypeScript SDKs support those events.